**Does "stop everything" need a loop?**

In a children's book generator, a lead agent coordinates helpers for story, rhymes and page layout. For the emergency stop, the developer loops over the helpers and halts each one, assuming a plain halt reaches only the lead.

Claude Managed Agents makes the loop unnecessary. In a multiagent session, a `user.interrupt` without `session_thread_id` interrupts every non-archived thread, including the primary one. In TypeScript:

```ts
await client.beta.sessions.events.send(sessionId, {
  events: [{ type: 'user.interrupt' }],
});
```

The `session_thread_id` field narrows the scope: pass it with the interrupt and only that thread stops, which suits a button that halts just the rhyme helper. Leaving it out by accident halts them all. One exception applies: when all threads are paused at the session's budget cap, an interrupt is accepted and ignored.